Before installing a Claude Code mod, you can see which events it handles and what it asks Claude Code to do, without running it. Running `claude plugin validate ./some-mod` on the plugin's directory prints that list. The listing is possible because a mod's hooks, its event handlers, have just one way to reach beyond their own code. Whether a hook wants to make a network request, start a process, read a file, call a model, add a command, or draw, it has to call the mods API.